An independent Mac developer is adding Zoom to a note-taking app written in Swift. He wants the meeting's sound samples and one participant's video frames delivered to his own code.

The Raw Recording guide in the Zoom plugin, a partner-built Claude plugin in Anthropic's knowledge-work-plugins repository, lists macOS as a platform with "Primary" support and shows the pattern. He gets a raw data controller from `ZoomSDK.shared().getRawDataController()`. Calling `subscribeAudioRawData` on it delivers PCM audio, read through `getBuffer()` and `getBufferLen()`. Calling `subscribeVideoRawData(forUser: userId)` delivers YUV frames for the chosen user:

```swift
let rawDataCtrl = ZoomSDK.shared().getRawDataController()

rawDataCtrl?.subscribeAudioRawData { audioData in
    let buffer = audioData.getBuffer()
    let length = audioData.getBufferLen()
}

rawDataCtrl?.subscribeVideoRawData(forUser: userId) { videoData in
    let width = videoData.getStreamWidth()
    let height = videoData.getStreamHeight()
}
```